**Q: I've run EDR on Linux for years, and I expected the analysis jobs from the Claude Science desktop app to appear as normal children of the app, as they do on our Macs. They don't. Is my agent broken?**

A: What you saw matches the app's design on Linux. There, the Claude Science desktop app runs sandboxed processes inside a separate PID (process ID) namespace with an isolated process view. As a result, host-level endpoint detection and response (EDR) tools won't see them as ordinary children of the app. On macOS, the sandboxed analysis processes run as ordinary child processes and are visible to host-level EDR, which accounts for the difference.

The standalone app has closed, and Claude Science is now in Claude. Access ended December 16, 2026 (January 8, 2027 for Enterprise).